**Cleanup tasks that unlink customers unannounced**

Tidying up can sever links to customers' Claude organizations without any email going to them. A developer who drops a tester from the app's **Test users** list ends the connection which that tester approved. A developer who deletes the app itself ends all of its connections simultaneously. Customers who should know have to be told by the developer, because neither action triggers a message from Anthropic under Linked billing, which is in beta on Claude Platform.